A coworking space keeps a list of the outside services that its desk-reservation site depends on, with a maturity note and governing terms for each. The developer is adding a row for logging members in with their Claude accounts.

The row describes signing in with Claude. Its status is Beta Service, meaning prerelease software. It is provided under the developer's agreement with Anthropic, such as the Commercial Terms of Service (https://www.anthropic.com/legal/commercial-terms), and under the Service Specific Terms (https://www.anthropic.com/legal/service-specific-terms). The maturity note should record two warnings. First, endpoints, parameters, and behavior can change during the beta. Second, the feature might not be suitable for production use. With those entries in place, the team can weigh the Claude option before adding it to the live reservation site.